The network policy 403, whose message reads `Access restricted by network policy. Contact IT Administrator.`, is the general error for restricted calls from a `limited` cloud sandbox in Claude Managed Agents (beta). The Claude API returns it for calls that fail with 403 and have no more specific vault or memory message. Since the API is its origin, adding hostnames to `allowed_hosts` does not remove it. The call must be moved out of the sandbox.